To adapt a Claude plugin (a package of skills and connectors for a role) to your team's tools and standards, you begin a customize session from the plugin itself. Go to your plugins, pick the one to change, and open its menu, where the entry to choose is **Edit with Claude**. One exception affects where this happens: if Claude reports that customizing works only in the desktop app, the session has to be launched from Claude Desktop.